The Memories API of Claude Managed Agents (beta) works on memories, the text documents of up to 100KB each inside a memory store (persistent, workspace-scoped storage). Its five operations are:

| Operation | Request |
| --- | --- |
| ListMemories | `GET /v1/memory_stores/{memory_store_id}/memories` |
| CreateMemory | `POST /v1/memory_stores/{memory_store_id}/memories` |
| GetMemory | `GET /v1/memory_stores/{memory_store_id}/memories/{memory_id}` |
| UpdateMemory | `POST /v1/memory_stores/{memory_store_id}/memories/{memory_id}` |
| DeleteMemory | `DELETE /v1/memory_stores/{memory_store_id}/memories/{memory_id}` |

`POST` appears twice: without a memory ID it creates a document, and with one it updates that document.